A board member at an energy company asks a plain question before a vote on hiring outside help: what would the company actually receive, and does the consulting firm have technical people or only strategists?

Under the partnership that Bain & Company and Anthropic announced on August 25, 2026, clients get Claude models combined with Bain's cross-industry experience in business transformation and AI deployment. On the staffing question, Bain's digital teams include more than 1,500 experts in AI, data, analytics, architecture and engineering. These specialists work alongside the firm's industry and capability practices. The joint client engagements span AI strategy, technology modernization, and AI-enabled operations.